A garden center keeps running out of one potting mix, yet its spreadsheet says the product sells only modestly. The shelf was empty for 7 of the last 28 days, and 42 bags sold in total. The inventory-planner skill in Anthropic's small-business plugin addresses this distortion by excluding stockout days from the denominator when it computes velocity, the daily sales rate:

```
velocity = units sold ÷ days the item was actually available
```

Dividing 42 bags by all 28 days gives 1.5 a day. Dividing by the 21 days with stock gives 2 a day, which is the figure the skill has Claude use. Its reasoning is that days with zero stock are not days of zero demand. Skipping this step, the skill warns, permanently under-orders exactly the items that keep running out.